The `New` method on `client.Beta.Vaults`, in the Anthropic Go SDK's beta namespace, creates a vault, the container for MCP server credentials in Claude Managed Agents. It accepts a human-readable `DisplayName` as a plain string and `Metadata` as string key-value pairs. In this call the vault is named "Alice", and the metadata records an external user ID.

```go
vault, err := client.Beta.Vaults.New(ctx, anthropic.BetaVaultNewParams{
    DisplayName: "Alice",
    Metadata:    map[string]string{"external_user_id": "usr_abc123"},
})
if err != nil {
    panic(err)
}
```